Researchers at a seed-breeding company have started working in a newer style of claude.ai project, and the developer of their grant-tracking app has sketched a second code path for labeling it. She doesn't need one.

A classic project bundles chats and has a `claude_proj_` ID. A project in the new projects experience is one ongoing conversation in which Claude coordinates related work, and its ID starts with `chan_`. The Admin API project tag endpoints, in beta for eligible Claude Enterprise organizations, set cost-reporting labels on both. One Python SDK function takes either ID:

```python
import anthropic

client = anthropic.Anthropic()

def set_cost_code(project_id, code):
    return client.beta.organization.apps.projects.tags.update(
        project_id,
        tags={"cost_code": code},
    )
```

Some projects are excluded and return `404`, such as those protected with trusted devices, deleted projects, and other organizations' projects.